**An error that lasts until retention is turned on**

Turning data retention on is what ends the Claude API error that Anthropic described on Dec 21, 2026 for certain customers with zero data retention (ZDR). The error appears when a customer has ZDR but is not eligible to use it with the model being called, and it continues as long as retention stays off. The model in question is Claude Opus 5.6, model ID `claude-opus-5-6`, which requires data retention by default.